Halfway through preparing for a review, a renewals specialist at a payroll firm spots a close date that is clearly out of date. She wants to ask Claude to fix it in Salesforce while she is there.

In the Sales Analytics Agent plugin on the Claude marketplace, a request like hers is covered by the description of the `salesforce-ask` skill, which says: "Load for record change requests to check limits." The skill, which otherwise guides pipeline reviews, is meant to be loaded when someone asks to change a record, so that limits get checked. The skill itself only reads. The plugin's included Salesforce server can create, update and delete records that her account can edit, unless its write tools have been blocked to enforce read-only access.